An IT administrator at an architecture firm is tidying the internal list of tools that staff can use. One entry, added by a project lead, reads "send Claude tasks from your phone, runs on your desktop." She needs to record its status accurately.

The entry refers to Dispatch, a feature associated with Claude Cowork that let someone message Claude from a phone and have it work on their computer. Dispatch was offered as a limited beta, and it was later retired. The accurate label for her list is therefore "limited beta, retired."

For staff who took part in that beta, she can add a note: Dispatch memory and chats move only if the user chooses to move them. She can link the support article "What happened to Dispatch in Claude Cowork" at https://support.claude.com/en/articles/13947068 for the instructions.